The name of a blocked file can still show up when Claude lists a SharePoint or OneDrive folder through the Microsoft 365 connector, but opening that file isn't possible. Searches behave differently: across SharePoint, OneDrive, or an entire mailbox, blocked files and emails are omitted, on the condition that the Microsoft Purview label is already in Microsoft's search index. Both behaviors are part of sensitivity label blocking, a beta feature that Owners and Primary Owners set up on Enterprise plans.